**Questions and answers on page layout in Anthropic's docx skill**

*What does the skill cover?*
Found at `skills/docx/SKILL.md` in `anthropics/skills`, it serves requests to create, read, edit or manipulate `.docx` documents and `.dotx` templates, with features such as letterheads, page numbers, headings, tables of contents, images, comments, tracked changes and find-and-replace. New documents are built with docx-js, the `docx` npm package.

*What is DXA?*
DXA is the unit docx-js uses for page and table measurements in the skill's instructions. One inch is 1440 DXA.

*What paper size results if none is set?*
A4. US Letter must be requested with `page: { size: { width: 12240, height: 15840 } }`.

*Should width and height be reversed for landscape?*
No. The portrait dimensions are passed unchanged with `orientation: PageOrientation.LANDSCAPE`, and docx-js performs the swap itself.

*How are table widths set?*
In two places: `columnWidths` on the table and `width` on every cell. Both use `WidthType.DXA`, and the column widths must sum to the table's width.

*Why not use percentages?*
PERCENTAGE widths break in Google Docs. Google Docs tasks themselves are outside the skill, whose description also excludes PDFs, spreadsheets and general coding unrelated to document generation.

*Which shading type is safe?*
`ShadingType.CLEAR`. The skill says never to use `SOLID`, which renders black.

*Can a thin table serve as a horizontal line?*
The skill advises against it and specifies a bottom border on a paragraph.

*How does text get pushed to the right with a row of dots before it?*
A `PositionalTab` inside a `TextRun` does this, using `alignment: PositionalTabAlignment.RIGHT` and `leader: PositionalTabLeader.DOT`. Literal dots and space padding are not to be used.